**May a quick tool answer before a slow one?**

Yes. If a lengthy export was requested first and a short lookup second, the lookup's result can go back first, and it can go back without the session pausing. Neither arrival order nor an idle status limits when a client replies: answers are accepted during `running`, in any sequence. This freedom holds in Claude Managed Agents sessions that have async tools, the setting chosen at creation with `async_tools={"type": "enabled"}` that keeps the agent active while tool calls are outstanding.